**How the executor learns that its advice was cut off**

An executor model that receives incomplete guidance is told so within the advice itself, because the API adds a notice to the end of the text. Your application can read the notice too when the result is the plaintext `advisor_result` variant. The notice states the configured limit, and for a limit of 2048 it reads:

```text
[Advisor output truncated at max_tokens=2048.]
```

Claude Platform's beta advisor tool (`advisor_20260301`, Messages API) adds it only for tool definitions that specify `max_tokens`.